**Avoiding transcript transfers between hosts**

Shipping transcript files between hosts is often the less robust way to carry agent work forward. The later run can get by with the outcomes of the earlier one: the analysis that was produced, the decisions that were made, the file diffs. A Claude Agent SDK app can record those outcomes as application state and write them into the prompt of a fresh session, so that it does not rely on session resume at all.